Rerunning a provisioning job that attaches a Bundle, adds a credential, and adds a domain entry leaves all three as the first run left them in the beta Claude Tag API, available to Claude Enterprise organizations only. The attach step answers `200` and hands back the Bundle target that already exists. The other two steps add nothing and answer `409`, with the codes `domain_already_exists` for the domain entry and `credential_already_exists` for the credential. Creating a Bundle is the exception, as a repeat makes a second one.